**Why a prompt warmed at startup can go cold**

An application that warms the Claude API prompt cache once with `max_tokens: 0` and then sits idle can lose the benefit, because pre-warmed entries still expire. Two remedies exist. On the default cache, repeat the warming call no more than 5 minutes apart. If users tend to leave longer gaps between requests, switch to the 1-hour cache duration. The limit at work here is the cache TTL (time to live), which is 5 minutes by default.